A developer writing an export script worries that she is missing rows. Her company-wide artifact query never offers a second batch, while her per-person query does.

That difference is how Get Artifact Activity, the beta Claude API endpoint `GET /v1/organizations/analytics/artifacts`, paginates. The ungrouped cube of `artifact_type` and `is_shared` is finite, returned in full and never paginated, so its `next_page` is always null and nothing is missing. Only queries with `group_by[]` paginate. For those, she passes the previous response's `next_page` value, an opaque cursor, unchanged as the `page` parameter. The `page` parameter is valid only together with `group_by[]`. With the cursor stored in `NEXT_PAGE`:

```bash
curl -G https://api.anthropic.com/v1/organizations/analytics/artifacts \
    -H "Authorization: Bearer $ANTHROPIC_API_KEY" \
    -d 'date=2026-09-01' \
    -d 'group_by[]=user_id' \
    --data-urlencode "page=$NEXT_PAGE"
```